Marisol has just become owner of her bureau's organization in Claude for Government. Her director handed her a list of changes to how the apps should behave for staff, and she doesn't know where those controls live or whether she must send every request up to the tenant administrator.

The place to work is the **Config** page in the admin portal, where tenant administrators and organization owners set product behavior for the people they manage. Its sidebar groups settings by category, such as **Product availability**, and each setting appears under its category. Unless a setting is noted otherwise, it can be set at both the tenant level and the organization level, so Marisol can handle those herself.

She should also check app versions. Where a setting names a minimum product version, earlier versions ignore it, so staff on older installs won't see that change.